**Q: Can an app hosting Claude Code use `awsPairs` to have AWS requests re-signed in the sandbox?**

Not through parent settings, which are the settings a host app passes when it launches Claude Code. A parent-supplied `awsPairs` pair in `sandbox.credentials` is never forwarded in any form capable of re-signing. There is one extra effect to know about. If the pair names one of the conventional AWS variables, Claude Code swaps it for an inert entry. That entry signs nothing, but it keeps the automatic pairing of `AWS_ACCESS_KEY_ID`, `AWS_SECRET_ACCESS_KEY`, and `AWS_SESSION_TOKEN` suppressed. So the restrictive side of the parent's pair survives and the re-signing side doesn't.